Having just downloaded an add-on to link her terminal assistant with the team chat, a QA tester expects to write out the server settings by hand. She asks what is left to do once it loads.

With the Slack plugin in Claude Code, the configuration step is handled for her. When the plugin loads, for example after she runs `claude --plugin-dir ./` inside the cloned `slack-mcp-plugin` folder, the Slack MCP server is configured automatically. That server is Slack's hosted service through which the agent searches and sends messages. The plugin supplies the settings in its `.mcp.json` file.

Her remaining task is to sign in. She is prompted to authenticate into her Slack workspace via OAuth. The workspace administrator also has to have approved MCP integration before she can use the feature.